**Q: Experienced infra person here. Could the Claude apps gateway's outbound calls be steered at the cloud metadata endpoint, and will the protection break my collector on a private IP?**

The gateway has a server-side request forgery (SSRF) guard for this. It covers requests to your identity provider (IdP), your OTLP collectors, and `provider: anthropic` upstreams. For those requests it resolves DNS, blocks link-local and cloud-metadata addresses, and by default also blocks loopback and `0.0.0.0`. It then pins the connection to the resolved IP, so the request can't be redirected to cloud metadata endpoints. Your collector is fine: the guard allows RFC 1918 private ranges, because IdPs and OTLP collectors commonly live on private IPs. The check works differently for other upstream providers and when a forward proxy carries the traffic.